**One dataset, several stories**

A nonprofit's quarterly statistics can support a story about financial health, one about impact, one about sustainability, or one about participant feedback, and no stakeholder group values all of them equally. A board member and a volunteer reading the same dashboard look for different numbers. When Claude turns those statistics into visuals, the way to handle this difference is to name the primary audience before the visuals are finalized and to bring forward the metrics that match that group's priorities.